**Controlling inputs in non-interactive Claude Code runs**

When Claude Code runs without a person at the keyboard, through `claude -p` or the Python or TypeScript SDK, its default is to go looking for local `CLAUDE.md` files, settings and MCP servers. The Claude Code team advises that for this kind of usage you usually want to name those inputs yourself. Flags for doing so include `--settings`, `--mcp-config` and `--system-prompt`.